# Troubleshooting: `relay authenticated` appears, but is the MCP tunnel working?

**Applies to:** an MCP tunnel in Claude Enterprise deployed on Kubernetes.

**Situation:** The `tunnel-client` log contains `relay authenticated`, yet a member's sign-in or tool call through the connector doesn't succeed.

**Why this can happen:** That line shows that Anthropic accepted the connect token. It doesn't establish that the domain and certificate are right, which only a tool call can prove.

**1. Confirm the whole connection check.** Each gateway pod should show `2/2` under `READY`, the `relay authenticated` lines should name your routes, and `at capacity` should not appear in the tunnel client's log.

**2. See what the proxy recorded.** Have the member repeat the tool call, and run this no later than 2 minutes afterward:

```bash
kubectl -n mcp-tunnel logs -l app.kubernetes.io/component=gateway \
  -c mcp-proxy --prefix --tail=-1 --since=2m | grep "request completed"
```

Look for the connector's hostname in `request_host`, then read `status`, which is your MCP server's response.

| Result | Meaning |
| --- | --- |
| `200` or `202` at the time of the request | The tunnel is working |
| `401` before sign-in | Expected behavior |
| Another status, or no line for the call | Find where the request failed |

**3. If sign-in is the failing part, check the OAuth metadata.** This step applies when the authorization server is inside your network, or its source-IP allowlist blocks Anthropic, and it has both a tunnel route and split metadata. Sign-in can fail when `authorization_servers` in the MCP server's `/.well-known/oauth-protected-resource` omits that route's hostname. Edit the document so that it lists the hostname.